A server-managed `defaultMode` setting is picked up by certain Claude Code sessions as of version 2.1.326. Sessions that start in auto mode by default take that `defaultMode` once settings load. There is a fallback: such a session takes Manual mode if settings fail with no stored copy and policy fails or requires it.